If `<thinking>` or similar internal markup appears in a reply from Claude Opus 5 while thinking is disabled, two prompt habits deserve review. One is any system prompt line forbidding the model to think or reason; delete it, because it increases the problem. The other is an instruction that names thinking tags specifically, which is less effective than a broad rule against all internal or system XML tags. Both changes target the thinking-disabled artifact called internal XML tags in output, or tag leakage.